Seeing `"name": "Default"` in a workspace lookup result is the sign that an ID belongs to a Claude Platform organization's default workspace. The check is useful after reading an ID from the `anthropic-workspace-id` response header, which reports the default workspace with a `wrkspc_` ID just as it does for other workspaces. To run the check, use an Admin API key and send that ID to the Get Workspace endpoint.